**Q: I've sat through plenty of product webinars that were all slides. My understanding is that Anthropic's Claude for Work session on Research and Google Workspace has real demos, not only a product lead talking. Correct?**

Correct. Anthropic's on-demand webinar "Claude for Work: Unlocking the power of Claude with research and the Google Workspace integration" has both. Scott White, Head of Product, Enterprise at Anthropic, shares the vision behind the two features, Research and the Google Workspace integration. Anthropic's Applied AI team follows him with live demonstrations in which Claude analyzes emails, calendar events and documents alongside web searches. Hannah Moran of Applied AI at Anthropic is listed with White as a featured speaker.